**Standardization for engineering teams and for agents: Spotify's finding**

Standardization that makes engineering teams effective also makes agents effective, according to Spotify. The company arrived at this finding while building a background coding agent on the Agent SDK and plugging it into its Fleetshift migration platform and Backstage software catalog. The agent in question is Honk, and Niklas Gustavsson discussed the lesson in his Code with Claude session.